**The `spend_limit` object in the Claude API**

A `spend_limit` is a configured cap on metered spend for one `scope` (what the limit applies to) and one `period` (the window over which it resets). Its unique tagged ID takes the form `spl_...`. The `amount` is a non-negative integer string in the minor unit of `currency`, the organization's billing currency as an ISO 4217 code, so `"50000"` is $500.00 in USD. When `amount` is `null`, no numeric cap is configured at that scope, and the effective report shows whether a limit applies.